**Clearing "bound to a different conversation" by hand**

The "bound to a different conversation" 400 from the Claude API, on models with preserved thinking such as `claude-haiku-5-5`, can be cleared by editing the history:

1. Delete the block the error names plus every later `thinking` and `redacted_thinking` block; otherwise the error returns for the next invalid one. If the history has `role: "system"` messages or two consecutive messages of one role, delete all `thinking` and `redacted_thinking` blocks.
2. Leave all other blocks in place and resend.
3. Never restore the deleted blocks.